Keys in `ExtraFields` are the JSON property names from the Claude API response, so a lookup uses the name as it appears in the JSON. The Anthropic Go SDK puts a property in this map when the response struct doesn't define it, which can happen with API features not yet present in the SDK. Each entry is a `respjson.Field`, and `.Raw()` returns its raw JSON. In this line, `res` is a decoded response struct.

```go
body := res.JSON.ExtraFields["my_unexpected_field"].Raw()
```